Two companies have merged, and each still keeps its own login system. An infrastructure lead hopes to point both sets of developers at the single server that already handles Claude Code sign-in for the first company.

That server is a Claude apps gateway, a self-hosted service between Claude Code clients and a model provider, and it can't take on the second login system. The gateway is not multi-tenant. It supports one OIDC issuer per gateway, the issuer being the identity provider that signs developers in, and configuring multiple OIDC issuers on one gateway is not supported.

The fix is to run separate instances, one for each issuer. The gateway is included in the `claude` binary, and a gateway server starts with this command:

```bash
claude gateway --config gateway.yaml
```